**I've run support for a regular online store, and I'm curious why a ticket site like StubHub would find it so much harder. Isn't it the same job?**

Anthropic's StubHub case study argues that it differs because of deadlines. Ticketing, unlike traditional e-commerce, runs on unforgiving ones: a customer who contacts support is often only hours or minutes from the event, so a slow reply could mean a missed concert or a ruined special occasion. StubHub, serving millions of fans, had to cut response times sharply and keep service quality high while handling increasingly complex issues around order tracking, ticket access and last-minute policy questions. The case study says traditional support models couldn't meet those demands.